While fixing one method in the Anthropic SDK for Python, Devon finds old-style markup in its docstring and in several others nearby. He enjoys tidying and is tempted to rewrite every one in the same pull request.

The CLAUDE.md guide of the anthropic-sdk-python repository first says what not to write, because the project's docstrings and comments are Markdown rather than reStructuredText (reST). Contributors avoid:

- reST roles (`:class:`, `:func:`, `:meth:`)
- double-backtick literals
- `:param x:` fields
- directives such as `.. warning::`

It then limits the cleanup: "Convert the reST in a docstring you are already editing. Don't churn the rest."

Devon is editing the docstring of the method he fixed, so he converts that one, for instance by moving its `:param x:` fields under an `Args:` heading. The neighbouring docstrings, which his change doesn't touch, stay as they are.